What should a wedding planner look at before agreeing that a test set for her Claude-powered vendor-matching assistant is good? The developer has drafted a paragraph describing it: mostly venue questions, some catering, a few on budgets.

The paragraph is not enough. In the Claude API skill's build-eval workflow (`/claude-api build-eval`), approval rests on the actual inputs, all of them, and not on a summary. Only a very large set is reviewed by stratified sample plus programmatic checks. The planner skims the real messages with three questions in mind:

1. Are these representative of what the app actually sees?
2. Are obvious cases missing?
3. Are there cases here that don't matter?

Reading them, she notices no rain-plan questions and four about a city she doesn't serve. The developer fixes both problems and shows her the set again before going further.